**Q: I'm an admin and got a notice about Microsoft 365 connector tools. If I switch one to Always allow, what changes for my users?**

The notice concerns 11 email-sending, calendar, automatic-reply, and Teams messaging tools for which Team and Enterprise users can't choose Always allow, the setting that lets Claude act without asking. You can set them to Always allow in Review write tools, in Review tool restrictions, or on the Tools tab.

The limit ends right away for each tool you set, and users can then choose Always allow. Some users may have chosen it earlier. That earlier choice can take effect right away, so Claude can stop asking them. Claude asks everyone else by default until they choose it. With several Microsoft 365 connectors, save the tool on each.